Alice curates exhibitions at a museum whose collections software is getting an agent that shares loan-schedule changes in Slack. Before any of her tokens can be saved, the Java backend needs a labeled place to put them, tagged with her account number in the museum's system.

A vault in Claude Managed Agents is that place: it holds MCP server credentials that a session can attach. With the Anthropic Java SDK, one call in the beta namespace creates it with a readable name and metadata:

```java
var vault = client.beta().vaults().create(VaultCreateParams.builder()
    .displayName("Alice")
    .metadata(VaultCreateParams.Metadata.builder()
        .putAdditionalProperty("external_user_id", JsonValue.from("usr_abc123"))
        .build())
    .build());
```

`displayName` carries the label. The `metadata` builder carries key-value entries, and here it records her museum account ID as `external_user_id`. Credentials are added afterwards, in a separate call to `client.beta().vaults().credentials().create`.